# Generating Brand Voice Guidelines in Claude Cowork

Brand Voice is a plugin for Claude Cowork built by Tribe AI. Its `/brand-voice:generate-guidelines` command turns a company's brand material into comprehensive, LLM-ready brand voice guidelines, meaning guidelines written for a large language model to use. The command accepts brand documents, conversation transcripts, a discovery report produced by the plugin's `/brand-voice:discover-brand` command, direct input from the user, or any mix of these. Its argument names the sources, as the argument hint shows:

```
<sources — documents, transcripts, or description of what you have>
```

A user can therefore point to specific documents and transcripts or simply describe the material they have.

The work itself follows the plugin's guideline-generation skill. Claude is told to begin by identifying every available source and classifying it as a discovery report, a document or a transcript. Analysis is then handed to two agents as needed: the document-analysis agent and the conversation-analysis agent.

Their findings are synthesized into one unified set of guidelines rather than separate summaries per source. Two structures are required in that result, a "We Are / We Are Not" table and a tone-by-context matrix.

The command also asks Claude to be explicit about uncertainty. Each section of the guidelines receives its own confidence score. Wherever something is ambiguous, Claude is to raise it as an open question and attach an agent recommendation. Claude then presents the key findings to the user and offers next steps.